**When ownership, headquarters, or the alert recipient changes**

Thirty days is the window in which a customer organization in Anthropic's Cyber Verification Program must report a material change to any of four things: security posture, ownership, headquarters, or security contact. That contact is a named person, supplied to Anthropic at every access level, who can receive alerts about security and misuse and has the ability to act on them. The two rules are called Notice of Changes and Security Contact, and neither is among the general requirements that apply to grants held by an individual.